**Terminology in the fhir-developer Skill: Systems and Codes**

Coded values in FHIR R4 pair a `system` URL, which names the vocabulary, with a `code` taken from that vocabulary. The fhir-developer skill, part of Anthropic's Claude for Healthcare plugin in the anthropics/healthcare repository, lists eight system URLs.

Four of them identify LOINC, SNOMED CT, RxNorm and ICD-10. LOINC is identified by `http://loinc.org`, SNOMED CT by `http://snomed.info/sct`, RxNorm by `http://www.nlm.nih.gov/research/umls/rxnorm`, and ICD-10 by `http://hl7.org/fhir/sid/icd-10`. The other four are HL7 terminology code systems that share the prefix `http://terminology.hl7.org/CodeSystem/`. Their endings are `v3-ActCode`, `observation-category` for Observation Category, `condition-clinical` for Condition Clinical, and `condition-ver-status` for Condition Verification Status.

For vital signs, the skill gives five common LOINC codes. Heart rate is `8867-4`, systolic blood pressure is `8480-6`, diastolic blood pressure is `8462-4`, body temperature is `8310-5`, and oxygen saturation (SpO2) is `2708-6`.

A system and code pair can appear in two shapes. A Coding holds the pair directly, and `Encounter.class` uses this form:

```json
{"system": "http://terminology.hl7.org/CodeSystem/v3-ActCode", "code": "AMB"}
```

A CodeableConcept wraps the pair inside a `coding` array and carries a `text` label beside it. `Observation.code` and `Condition.code` use this form:

```json
{"coding": [{"system": "http://loinc.org", "code": "8480-6"}], "text": "Systolic BP"}
```

The skill counts a CodeableConcept in `Encounter.class` among the common mistakes, since that element takes the unwrapped Coding.